**I always figured an API key could do everything in our Claude Console organization, member invites included. Did I get that wrong?**

That belief is out of date. On January 7, 2027, the default changed so that API keys can no longer perform sensitive actions in a Claude Console organization. Inviting members is one example of a sensitive action.

Use an access token for those actions instead. There is one exception to the default: a setting that lets API keys perform sensitive actions, which Anthropic turned on for most organizations whose keys had recently done so. If yours is among them, ask an admin to check the setting, because it also lets API keys manage admins.